**Q: Which workspace do my Managed Agents resources end up in when Terraform creates them?**

On the Claude API, the credential generally decides. Managed Agents resources handled by the Anthropic Terraform provider's default block (the one with no alias) land in whichever workspace that block's credential acts in. At a terminal, the default block uses the active `ant auth login` profile, so check that it is a login for the workspace you intend. That workspace must already exist when you run a plan. If Terraform is supposed to create it, do so in a first configuration and manage the agent resources from a second one. The exception is a personal or service account key scoped to the organization: there, `workspace_id` in the provider block determines the workspace.